`zoom/videosdk-linux-raw-recording-sample`, `tanchunsiong/videosdk-linux-qt-quickstart` and `tanchunsiong/videosdk-linux-gtk-quickstart` are the three GitHub sample repositories that the video-sdk/linux skill lists for the Zoom Video SDK for Linux. The skill is part of the partner-built Zoom plugin in `anthropics/knowledge-work-plugins`. It describes the first repository (raw-recording-sample) as the official raw data sample, the second (qt-quickstart) as Qt6 UI integration, and the third (gtk-quickstart) as GTK3 UI integration.